**Still learning Rust error handling. When calling Claude, which lines get a `?`, and what does `main` have to return for that?**

In the Anthropic Rust SDK quickstart for the Claude API, `?` passes errors upward at two points: when the client is created with `Client::from_env()?`, and when the request is awaited with `client.messages().create(params).await?`. The function is an async `main` under `#[tokio::main]`, returns `anthropic::Result<()>`, and closes with `Ok(())`.

```rust
use anthropic::{
    Client,
    types::messages::{MessageCreateParams, MessageParam, Model},
};

#[tokio::main]
async fn main() -> anthropic::Result<()> {
    let client = Client::from_env()?;

    let params = MessageCreateParams::builder()
        .model(Model::ClaudeOpus5_6)
        .max_tokens(1000)
        .messages([MessageParam::user("What is a borrow checker?")])
        .build();
    let message = client.messages().create(params).await?;

    println!("{}", message.text());
    Ok(())
}
```

The builder's `.build()` call has no `?` after it.